**Setting `mcp_servers` in the manifest**

`mcp_servers`, when set in the Claude Office add-in manifest, applies one list of MCP servers to the whole organization. Per-user lists belong in the bootstrap endpoint, the customer-hosted HTTPS endpoint that returns JSON for each user. Because the value is JSON inside a shell argument, it is single-quoted when passed to `build-manifest.mjs`, the manifest script of the `claude-for-msft-365-install` plugin:

```bash
mcp_servers='[{"url":"{{gateway_url}}/deepwiki/mcp","label":"DeepWiki","headers":{"Authorization":"Bearer {{gateway_token}}"}}]'
```